To hide a gap in which the quote-builder plugin disappears for staff, a roofing contractor's developer schedules every automated upload for 3 a.m. The gap comes from content scanning in Claude Enterprise. A version uploaded through the Plugins API never waits for its scan, which runs in the background. On an unpinned organization-owned plugin the upload is normally served at once, and members then lose the plugin until its `content_scan` reads `completed` with `pass` or `warn`. A failed scan would keep it withheld well past 3 a.m.

Pinning removes the need for the schedule. Before uploading, he chooses the current version with `POST /v1/organizations/plugins/{plugin_id}`, which sets `served_version_pinned: true`. Members stay on that version while the new one is scanned, and he promotes the new one after reading its result. The pin is permanent, so each later API upload is served only when someone chooses it.